**What is WRTN, and what does it have to do with Claude?**

WRTN is a consumer AI aggregator operating in South Korea and Japan, meaning it gathers AI services into one platform for everyday users. It builds on Claude through the Claude Platform, using the model to drive natural character interactions and creative storytelling for millions of users across Asia. Anthropic's customer case study on WRTN files the company under the entertainment industry, gives its size as small and places it in the Asia Pacific region. The same case study calls WRTN a leading consumer AI aggregator in those two countries.